**Q: I've been holding off on asking Claude for things in our little Slack group DM, because I heard that DM usage counts against my own seat. Am I paying for these requests out of my seat?**

You aren't. Work that Claude Tag does in a Slack group DM bills to the organization, not to the seat of whoever made the request. That matches channel billing, which also goes to the organization.

What you heard is true of a different kind of conversation. A one-to-one DM between `@Claude` and a user who has connected a Claude account runs on that user's own claude.ai account, and its usage bills to that user's seat. In a group DM, Claude acts with its own service accounts and the organization carries the cost.